**Reading the parentheses in `task output swap refused`**

Claude Code's `task output swap refused` message, which appears in a Bash tool result, names the failed check in parentheses. Examples include `tasks dir moved or linked`, `output symlink was re-pointed`, `output file identity changed`, and `not a regular file`. These reasons report one condition: something at or along the path of the command's output file is no longer the file Claude Code created under its temp directory. A `To recover:` sentence accompanies only some of the reasons, so its absence is normal for others.